A toy retailer's analyst wants the store assistant to dig into why weekend sales dipped, without the digging step being able to propose edits. The merchant agent in anthropics/commerce-agents has an analysis delegate for this. Turning on `enable_analysis`, which is off by default, registers `run_analysis`, a `DelegateExtension` built by `build_analysis_delegate` in `merchant_agent_runtime/analysis.py`.

The delegate's tools are a submit tool, a progress tool and the `ANALYSIS_READ_TOOLS` from `merchant_agent/analysis.py`. It also gets a query tool when the backend implements `MerchantBackend.execute_analysis_query`, and `analysis_sql_only` then leaves the per-series reads off. The delegate holds no staging tool, which meets the analyst's condition, since staging is how every write begins. Its result is recorded in `seen_analyses` and rendered as its own metrics card.